# How to change the attribution Claude Code adds to commits and pull requests

Attribution is the text that Claude Code attaches to git commits and pull request descriptions. The `attribution` object controls it through three sub-keys, and each is allowed in any settings file (user, project, local or managed).

**1. Choose the commit text.** `attribution.commit` is a string that may include git trailers. Left unset, it yields `Co-Authored-By: <name> <noreply@anthropic.com>`, with the model name, such as `Claude Sonnet 5`, in place of `<name>`. A commit made by a subagent names that subagent's model instead. Write your own string to replace the trailer, or an empty string to hide commit attribution.

**2. Choose the pull request text.** `attribution.pr` is also a string. The default line is:

```
🤖 Generated with [Claude Code](https://claude.com/claude-code)
```

An empty string removes it.

**3. Decide on the session link.** `attribution.sessionUrl` is a Boolean that defaults to `true`. It concerns cloud and Remote Control sessions, where Claude Code tells Claude to add the claude.ai session link: a `Claude-Session` trailer on commits and a URL in pull request descriptions. Set it to `false` to omit that link.

**4. Save the object.** This file customizes the commit text, hides the pull request line, and drops the session link:

```json
{
  "attribution": {
    "commit": "Generated with AI\n\nCo-Authored-By: AI <ai@example.com>",
    "pr": "",
    "sessionUrl": false
  }
}
```

Once `commit` or `pr` is set, Claude Code ignores the deprecated `includeCoAuthoredBy` setting and uses its default text for whichever of the two remains unset.